Retry logic for the Claude API needs two paths for a 429 response, since a wait time isn't always supplied. Where one is supplied, the client should pause for that many seconds, because going sooner might fail. Where it is missing, the code can't read a delay from the response. Absence is certain for the 429 caused by hitting the monthly spend cap and possible for other 429s. The header to check for is `retry-after`.